**One message for the reminder, another for configuration**

An agent harness that bundles a one-turn text reminder and a configuration change into the same system message gets a 400 error from the Claude Messages API. The request needs two `role: "system"` messages. One holds the reminder text with `clear_at: "next_user_message"`, a beta field enabled by the header `mid-conversation-system-clear-at-2026-08-21`. The other holds the configuration and has no `clear_at`. The field that triggers the rejection is `output_config`, and the error says so: `output_config is not permitted on a turn-scoped system message (clear_at: 'next_user_message')`.